**Some thinking blocks come back with no text, so I filter them out before saving the chat, then reconstruct it later. Any risk?**

Both steps are causes of prefix check failures on Claude models with preserved thinking, such as Claude Fable 5.2 and Claude Sonnet 5.5. The prefix check runs when you send thinking blocks back. It fails if `system`, `tools`, or an earlier message changed after a block was produced, or if a block between others was left out or moved.

Skipping thinking blocks whose text is empty is one cause, and rebuilding a saved conversation is another. Each has a fix of its own. The basic habit is to send each assistant turn back exactly as the API returned it, empty thinking blocks included.